AWS CLI setup for Claude on Amazon Bedrock (`bedrock-runtime`) assumes an AWS account with programmatic access configured, and it takes three steps. First, install version `2.13.23` or newer. Second, configure credentials with the AWS configure command, or find them under **Command line or programmatic access** in the AWS dashboard and follow the directions in the modal window. Third, verify that they work:

```bash
aws sts get-caller-identity
```